**`MCP_INSPECTOR_SECRET_KEY`**

`MCP_INSPECTOR_SECRET_KEY` contains the passphrase itself that encrypts the MCP Inspector's file secret store. Use a generated, high-entropy value. The preferred alternative, `MCP_INSPECTOR_SECRET_KEY_FILE`, points to a file holding the passphrase instead. Setting both key variables, with a non-blank `MCP_INSPECTOR_SECRET_KEY`, is an error. The web, CLI, TUI and `mcpdo` clients all read this variable.